Starting her first week as a production analyst, Mei wants to know which few things every other plant record ties back to. In the claude-for-manufacturing plugin's consolidated dataset, the workbook built by `data-consolidate`, the join hangs off five anchors:

- `parts`: one row per part, keyed on part number, with description, standard cost and UOM (unit of measure).
- `production_work_orders`: keyed on production work order number.
- `sales_orders`: one row per sales order line, keyed on sales order number, with customer, part, qty, promised date and price.
- `lots`: one row per lot or batch, keyed on lot number.
- `assets`: one row per machine, keyed on asset ID, with location.

Anything else that comes in, such as inventory or downtime, counts as an entity too. It receives its own tab and is never folded onto one of the five anchors.